**Q: I see both `tools` and `toolConfig` in the TypeScript Agent SDK options. What's the difference, and how do I just get the usual Claude Code tools?**

`tools` is where you say which tools you want. It accepts either an array of tool names, such as `["Bash"]`, or the preset object that gives you Claude Code's default tools:

```typescript
import { query } from "@anthropic-ai/claude-agent-sdk";

const result = query({
  prompt: "Analyze this code",
  options: {
    tools: { type: "preset", preset: "claude_code" },
  },
});
```

`toolConfig` serves another purpose: it takes a `ToolConfig` value and configures how built-in tools behave. Both options are `undefined` by default. One caution for the array form is that it should include `'Skill'` if you also pass the `skills` option.